**Can I pass my hook function straight in, like `hooks=[my_hook]` on `ClaudeAgentOptions`? I'm using the Claude Agent SDK for Python.**

Registration has two layers. First wrap the function in a `HookMatcher`, imported from `claude_agent_sdk`. Then place that matcher in a list under its event name in the `hooks` dict of `ClaudeAgentOptions`.

```python
from claude_agent_sdk import ClaudeAgentOptions, HookMatcher

matcher = HookMatcher(matcher=None, hooks=[my_hook])

options = ClaudeAgentOptions(
    hooks={"UserPromptSubmit": [matcher]},
)
```

Here `my_hook` is your async hook function, which the SDK calls on a lifecycle event. The form `hooks=[my_hook]` belongs to `HookMatcher`, whereas the `hooks` field of `ClaudeAgentOptions` maps event names to lists of matchers. The key `"UserPromptSubmit"` names the event that fires when a user message is about to go to the model.